Suppose a Claude Pro subscriber who bought the plan on the web moves up to Max before the current cycle ends. Anthropic bills right away instead of waiting for the renewal date, charging a full month of Max reduced by whatever Pro value was still unused. The billing cycle restarts, and the following renewal is billed at full price. The same prorated calculation applies to mid-cycle upgrades on web-purchased Pro, Max, and Ultra plans, and the invoice that results is known as a plan change invoice.